A developer at a veterinary clinic chain copied her mail configuration from an older booking app, including port 465. Her self-hosted Managed Agents server runs appointment agents, and she wants an email whenever risk detection, the feature that reviews agent sessions, finds new high-risk ones in its daily check. The server log instead contains this text:

```
mail.port: 465 is a port for TLS from the first byte
```

The message is a settings error caused by giving `mail.port` the value 465. The fix on a self-hosted Managed Agents server is to change `mail.port` to `587`. She can see the same mail error through the `check-mail` command as well as in the log. After editing the port, she restarts the server.